A public library's chat window shows nothing useful when a patron asks whether a novel is on the shelf, even though the request describes a catalog lookup function. The application prints text blocks and never runs the lookup. On the Claude API, `stop_reason: "tool_use"` means Claude is calling a tool that the application's own code must run. Loop over the content and execute each call from its name and input, as in this Python code:

```python
def execute_tool(name, tool_input):
    return f"{tool_input.get('title')}: 2 copies available"

if response.stop_reason == "tool_use":
    for block in response.content:
        if block.type == "tool_use":
            result = execute_tool(block.name, block.input)
```

The result then goes back to Claude so that it can write the final answer. If the request enables Resumable Messages, which are in beta, the tool calls can be in earlier responses of the turn.